Manual copy/paste mistakes are a hazard when authorizing a browser demo against the Zoom Team Chat API. Keeping the whole OAuth flow within the app avoids them. For browser demos, this is the advice of the Team Chat OAuth setup example in the partner-built Zoom plugin for Claude (anthropics/knowledge-work-plugins), which presents the technique under the heading "In-App Web Flow Pattern (Recommended)".